Generating a user interface from existing code, syncing designs and components, and shipping faster are the outcomes promised by a canvas-based design plugin in the Claude marketplace. Its listing puts them in one line: "Generate UI from your code, sync designs and components, and ship faster." That plugin is Wonder, and the claim of faster shipping is the listing's own.